**My instinct is to keep things tidy: a fresh Anthropic organization for the Google Cloud user profiles, another for the Bedrock ones. Good idea?**

Not if you also serve end customers on the Claude API. In that case, for Amazon Bedrock, Claude Models on Google Cloud (Google managed), and Microsoft Foundry, create every user profile in the organization that already serves those customers on the Claude API. Don't create a new organization for each platform. If you keep a separate organization for your own usage, don't put the profiles there either.

A user profile's ID is what attributes a request to an end customer. With all the profiles in that one organization, each end customer has a single user profile and a single ID across the Claude API and these three platforms.